The cold-start-interview skill is the supervising professor's one-time setup for the legal-clinic plugin, which Anthropic publishes for law school clinics in its claude-for-legal GitHub repository. The skill states limits on its own role. It does not make supervision decisions: the supervision style is the professor's call, and the interview just asks and records. It also does not onboard students, which is handled by a separate command, `/ramp`.